**Recording the way a spend limit increase request was resolved**

The Claude API distinguishes two ways in which a spend limit increase request can be resolved, and it models each with its own beta type. One is `BetaSpendLimitIncreaseRequestAutoApprovalResolution`, and the other is `BetaSpendLimitIncreaseRequestDecisionResolution`. A request's resolution takes one form or the other, and the union type covering both is `BetaSpendLimitIncreaseRequestResolution`:

```
BetaSpendLimitIncreaseRequestResolution = BetaSpendLimitIncreaseRequestDecisionResolution or BetaSpendLimitIncreaseRequestAutoApprovalResolution
```